For a music-lesson practice coach built on Claude through Google Cloud's Agent Platform, one developer tracks replaced storage in a hand-kept spreadsheet with a column of guessed "safe to remove" dates. The guesses are unnecessary.

The project uses Enterprise Frontier Safeguards (EFS), which is in beta and keeps encrypted copies of covered prompts and responses in Cloud Storage buckets. Its key and bucket settings, called data controls, can be retrieved with the beta data controls API on the Claude API. A replaced key appears in `retired_keys` and a replaced bucket in `retired_buckets`, with an `expires_at` time listed there. The resource must be kept until that time, working and with its granted access.

Timing matters when reading the lists: a key or bucket moves into them only after EFS stops using it for new data. Absence from the list after a change is therefore no permission to delete.